**The `content` of a running result (async tools, Claude Messages API)**

A running result is a `tool_result` with `status: "running"`. Its `content` should say that the work is still running and include whatever identifies it, such as a job ID. Claude (for example, `claude-opus-5-6`) needs that ID when another of your tools accepts one, such as a tool that cancels the work. With several calls running at once, repeating the ID in each late result can help Claude match output to its call.

```json
{ "type": "tool_result", "tool_use_id": "toolu_01", "status": "running", "content": "The build is still running. Job ID: job_42." }
```